Fatima owns a tutoring business and is the Primary Owner of its Claude Team plan. She clicked "Export Data" under Organization settings > Data and privacy, and no file landed in her downloads folder. She's been checking the business's shared front-desk mailbox, with no luck.

Claude's organization data export, offered to Primary Owners on Team and Enterprise plans, arrives as a link in an email. The export has to be generated first, and there may be a small delay while that happens. Once it has been processed, the download link is sent to the email address associated with the Primary Owner's own Claude account. Fatima should watch the inbox for the address tied to her account and download promptly when the message comes, since the link expires 24 hours after it's created and may work only once.